A research technician has stalled while setting up Claude for her lab work. One colleague says to let Claude keep track of things, another swears by hand-written background documents, and she fears committing to the wrong system.

The choice is between Claude's memory, a folder of files that Claude can open, or both. None of these is the right answer, and she can change her mind later. Memory, when turned on, needs no effort and fills in as she works, though Claude picks the contents and she should read them periodically. A folder holds exactly what she adds and can be shared or moved to another tool, but she must keep it current. Using both means memory for her working style and files for each project's details.